**Can I create Claude Managed Agents sessions ahead of time to "warm up" their containers? My plan is to call create early so the sandbox is already running when a user arrives.**

That plan won't warm anything. Creating a session doesn't by itself provision the sandbox (the container where the agent's tools run), and it doesn't begin any work. If the create call has no `initial_events`, the session is merely registered, and its sandbox comes up at the point when the session first needs it.

An early create call does accomplish one thing: attached resources are resolved at that moment, so you'd learn about a bad `file_id` or an unreachable GitHub repository right away. To seed the session with work as part of creating it, pass `initial_events`.